**My usage report came back with a 400 and something about a CMEK key. Is that a known error?**

Yes. The Claude API's Get Token Usage By Dimension endpoint (`GET /v1/organizations/analytics/usage`, in beta) lists one error code of its own, `cmek_key_disabled`, and it is returned with HTTP status 400. You will see the code as the value of `error.details.error_code` in the response body.

That code is not the only way a call can fail. The endpoint can also return the Claude API's general HTTP errors. A 400 can have another cause too: organizations with HIPAA readiness enabled cannot use this endpoint, and their requests get a 400. Read the error code in the body before assuming which case you hit.